**What does the Field monitor agent actually do during a run, in order?**

Its prompt, the Markdown body of `agent.md` in this Claude Managed Agents quickstart, lays out five numbered steps. Given a topic and a lookback window, which defaults to 7 days, the agent is told to:

1. Search for posts in the window that match the topic.
2. Cluster those posts by theme.
3. Write up each cluster with a one-paragraph synthesis, the 2-3 strongest sources and a "so what" line.
4. List, separately, the people whose posts drove the most discussion.
5. Write a dated digest page to Notion under the team's field-watch database.

The agent definition also declares a Notion MCP server, named `notion`.